In Anthropic's Claude for Manufacturing plugin, the shared file `absent-is-not-zero.md` states that "A window that does not cover the event is not evidence about the event." A window here is the span of time that a set of data, such as an export, covers. The file tells the plugin's skills not to reason from adjacent data as if that data were the event itself.